**Q: I'm a sub-investigator. I figured financial disclosure was just the PI's paperwork, done once at the start. Does Anthropic's clinical-trial-protocol skill see it that way?**

No, on both points. The conflict-of-interest policy in the clinical-trial-protocol skill, part of Anthropic's life-sciences repository, follows 21 CFR Part 54 (Financial Disclosure by Clinical Investigators), and it has all investigators and sub-investigators disclose financial interests. The duty is not limited to the principal investigator (PI).

Disclosure also recurs. Investigators complete a financial disclosure form annually and at study completion, then submit it to the sponsor. The sponsor maintains the disclosure records and submits them to the FDA with the marketing application.